When is it safe to let client traffic back in after restoring the database of self-hosted Claude Managed Agents? The answer depends on whether an agent can actually execute something in the restored deployment. If it can't, leave the clients off and work through troubleshooting; if it can, restart them. You find out by starting a session on the restored deployment, once its sandboxes are up, and asking the agent to run a command.